**New to this: I'm running an eval improvement loop for my Claude app on a CI runner that gets wiped after the job. Is there anything I should save?**

Yes, save each round's `vN/` directory. In the `/claude-api hillclimb` loop, every round writes its record to a directory of that form: the change patch, the per-case `results.jsonl`, the aggregate `summary.json` and the transcripts under `traces/`. When the session or machine is ephemeral, as with a CI runner or a remote session, also copy each round's `vN/` to storage that survives it.

The copy is in addition to the normal layout, so keep writing `vN/` locally as usual. If the runner is wiped with no copy made, the recorded evidence for that round's scores goes with it.